Replies from a museum-gift-shop inventory assistant are each half a second slower than expected. Profiling points to the function that fetches Google access tokens from an in-house service. The developer had assumed it would run once at startup.

That function was passed to the Python client for Claude Models on Google Cloud (Anthropic managed) as a token provider, meaning a function or token source that returns an access token:

```python
from anthropic import AnthropicGoogleCloud

client = AnthropicGoogleCloud(token_provider=fetch_token)
```

The client asks the provider for a token on every request. Caching and refreshing are your job, so `fetch_token` should keep the current token, return it while it is valid, and fetch a new one when needed.

The Go SDK behaves differently. Its `TokenSource` option takes an `oauth2.TokenSource`, and the client caches the token until that token expires.